An online marketplace keeps a vector for every product listing so that its Claude shopping assistant can find similar items. As the catalog grows, the index eats memory and the storage bill climbs. The vectors are Voyage AI embeddings, since Anthropic does not offer an embedding model.

Quantization addresses this. It converts high-precision values, such as 32-bit single-precision floats, to lower-precision formats. Moving to 8-bit integers cuts storage, memory, and costs by 4x, and moving to 1-bit binary values cuts them by 32x.

Supported Voyage AI models enable it through the `output_dtype` parameter, which takes `float`, `int8`, `uint8`, `binary`, or `ubinary`. The marketplace would set `int8` or `uint8` for the 4x saving, or `binary` or `ubinary` for 32x. The default, `float`, retains the highest retrieval accuracy. MongoDB's Atlas Embedding and Reranking API reference lists which models support each type.